**The `display_name` parameter of Update External Key**

`display_name` is a body parameter of the Claude API's Update External Key endpoint, `POST /v1/organizations/external_keys/{external_key_id}`. It holds a human-friendly display name for the CMEK external key config. The parameter is optional and takes a string or null; a string must be at least 1 and at most 255 characters long. Unlike `geo` and `provider_config`, it stays editable after workspaces reference the config.

```json
{"display_name": "prod-us-key"}
```